**Reference passage: release status, platforms and data handling for session threads**

In Claude Managed Agents, every agent in a multiagent session does its work in a session thread, which has its own event stream. Four properties describe where the feature runs and how its data is treated.

*Status.* Session threads have no switch to turn on: they are always on in Managed Agents. They are in beta, and that holds on every model. Requests need the beta header `managed-agents-2026-04-01`. Beta headers give access to experimental features and new model capabilities before they become part of the standard API.

*Platforms.* The beta is offered in four places:

- Claude API
- Amazon Bedrock
- Claude Platform on AWS
- Claude Models on Google Cloud (Anthropic managed)

*Zero data retention (ZDR).* Managed Agents, session threads included, is not eligible for ZDR. There is one exception, which is self-hosted Managed Agents under Legacy ZDR. Sessions are stateful resources, and a transcript persists until you delete it. The endpoints that this data-handling status applies to are `/v1/agents`, `/v1/sessions` and `/v1/environments`.

*HIPAA.* Managed Agents is not eligible for HIPAA. The status covers all Managed Agents sub-features, so session threads are not eligible either.

The ZDR and HIPAA entries differ in one respect that is easy to confuse. The self-hosted Legacy ZDR exception is attached to zero data retention, while the HIPAA status is stated for every sub-feature of Managed Agents.